**Can I match imported GitHub tokens by their SHA-256 fingerprint?**

*The schema shows `token_fingerprint_sha256`, so I planned to join on it.*

That won't work: the field is part of the schema but is not populated. On the Claude Compliance API's `github_token_import` activity (`GET /v1/compliance/activities`), which records an attempt to import a personal GitHub access token for Claude Code, two other optional fields describe the token. `github_username` gives the GitHub username the token authenticates as, when that is known. `granted_scopes` gives the scopes granted to the token, when available, and it is a single string, not an array. Either may be null or absent, so don't depend on them being present in every event.